Riders report broken bikes to a bike-share chatbot, and Claude turns each report into a `log_repair` call with enforced argument types. A curious new hire asks which pieces of one such request remain on the API side afterward: the rider's message, Claude's reply, or the tool's field definitions.

The chatbot relies on strict tool use, meaning `strict: true` on the tool in a Messages API (`/v1/messages`) request. Under zero data retention, a single item is cached: the JSON schema, which here is the `input_schema` describing fields such as `dock_id` and `fault_type`. It stays cached for up to 24 hours since last use. The prompts and Claude's outputs are not stored, so the rider's words and the reply fall outside the cache.

This eligibility is qualified, and restrictions apply to Covered Models.